As long as your organization still needs its Claude Enterprise MCP tunnel, for example because members use connectors whose URLs include the tunnel domain, the tunnel stays. Finishing a Docker Compose setup and passing the test tool call is no reason to take it away. The point at which the tunnel is no longer needed is the only time for cleanup, which means removing the tunnel.